SSH keys and shell start-up files live in a user's home folder, which is why administrators of Claude Desktop on 3P (third-party) are told not to give Claude that folder as a workspace. A listed path covers everything beneath it, so an entry for the home folder would also take in those keys and files. Specific working folders belong in the list instead. The warning concerns the `allowedWorkspaceFolders` key ("Allowed workspace folders") in the app's managed configuration.